A subject line, preview text, body and send-ready review checklist are what one skill in the Claude marketplace plugin Mailchimp Skills – Automations.app prepares for a Mailchimp email. The email can be a newsletter, a launch or a promotional message. Sending is outside its scope, since the listing says that it drafts and does not send. This skill is `mailchimp-campaign-drafts`.